Fatima is writing a one-page cheat sheet for seasonal staff at a ticketing agency. Her team has added the Customer Support plugin for Claude, and new hires keep asking her what to type for each task.

The plugin has five slash commands, which are commands that begin with a forward slash. Each one covers a single support job, so her sheet needs five lines:

- `/triage` categorizes and routes tickets.
- `/research` looks up answers across connected tools.
- `/draft-response` writes customer-facing replies.
- `/escalate` builds escalation briefs.
- `/kb-article` creates self-service content from resolved cases.

A new agent who has to answer a customer finds `/draft-response` on the sheet, while one whose issue needs engineering or product attention finds `/escalate`.